Sequential execution is the strategy of running the tool calls from a single Claude API turn one after another. Although parallel tool use delivers several calls together, the API does not require starting them together. Three tool characteristics might make the sequential approach better than a concurrent one: side effects, shared state, and ordering requirements. The developer makes this choice according to what the tools do.